Claude Mythos Preview and Claude Mythos 5 are described by Anthropic as models with significantly stronger cybersecurity capabilities, especially in exploit reasoning. Anthropic says this capability carries the greatest potential for misuse in security. For that reason, it limits initial access to the models to a small number of partners through Project Glasswing, which it presents as its approach to dual-use with Claude Mythos models.